**Claude's `/cost` and `/usage` analytics endpoints each gave me a different `data_refreshed_at`. Which one limits my query when I'm working out per-token rates?**

The earlier one. When you derive a realized rate with the Usage and Cost Analytics API, dividing cents from `GET /v1/organizations/analytics/cost` by token counts from `GET /v1/organizations/analytics/usage`, set `ending_at` at or before the earlier of the two `data_refreshed_at` values that the endpoints have returned. There is a second rule for the range: `starting_at` and `ending_at` should both fall on UTC midnights. In practice, take the earlier refresh time and step back to a UTC midnight at or before it. Send that identical range to both endpoints so that the amounts and the token counts cover the same period.